Conspicuously marking a message "Not a Contribution," or otherwise designating it so in writing, keeps it outside a definition that takes in any electronic, verbal, or written communication to Anthropic or its representatives. Examples covered are mailing lists, source code control systems, and issue trackers run by or for Anthropic to discuss and improve the products it owns or manages (the "Work"). This is how the Individual Contributor License Agreement v2.2 for Claude for Financial Advisors defines "submitted."